# Report codes in Plugins API marketplace validation

Claude Enterprise organizations can use the Plugins API to validate plugin marketplace content, meaning to learn what a synchronization would do with it, through `validate_repository` or `validate_archive`. Both return the same report, and every finding in it has a stable code.

A code appears in one of three places. `manifest_error_code` is set when nothing could be validated. Each entry in `plugin_errors` has an `error_code`, and so does each warning under `plugin_warnings`. A plugin with several problems gets the first problem's code in `error_code`, while its `error` text joins all of the messages.

```json
{
  "name": "deploy-helper",
  "error": "The plugin has a top-level bin/ directory.",
  "error_code": "marketplace_sync_bin_directory_not_allowed"
}
```

The set of codes can grow, and the position of an unfamiliar code gives its meaning:

| Position | Meaning |
| --- | --- |
| `manifest_error_code` | The content could not be validated. |
| A `plugin_errors` entry | The plugin would be skipped. |
| A warning | Validation found no reason to skip the plugin. |

Eight codes describe transient conditions, where an identical request might succeed later. Four concern the host: `marketplace_host_rate_limited`, `marketplace_host_server_error`, `marketplace_host_timeout` and `marketplace_host_unreachable`. The others are `marketplace_repo_access_denied`, `marketplace_sync_transient_fetch_budget_exhausted`, `marketplace_validate_network_error` and `marketplace_validate_deadline_exceeded`, the last of which is transient usually rather than always.

One warning is only a prediction. With `marketplace_sync_plugin_not_scannable`, validation estimates that a plugin's files are too repetitive for the content scan, a check of plugin files that organizations may have on or off. The warning shows up even in organizations that do not scan plugins. Its absence proves nothing about the scan, which can still end `errored`.